To display another participant's video in a Zoom Video SDK web app, and to remove it again, one handler covers both cases. When `payload.action === 'Start'`, it calls `stream.attachVideo()` for `payload.userId` and appends the result; otherwise it calls `stream.detachVideo(payload.userId)`. The Zoom plugin's troubleshooting guide registers this handler on the `peer-video-state-change` event:

```javascript
client.on('peer-video-state-change', async (payload) => {
  if (payload.action === 'Start') {
    const element = await stream.attachVideo(payload.userId, VideoQuality.Video_360P);
    container.appendChild(element);
  } else {
    await stream.detachVideo(payload.userId);
  }
});
```